Where an agent's model requests are served can be fixed in Managed Agents (beta), either on the saved agent or for one session. At agent level the choice goes into the `model` object on create. For one session it goes into the `model` of an `agent_with_overrides` object. In both spots the value is `"us"` or `"global"`, and the key is `inference_geo`.

```typescript
// TypeScript: `agent` for client.beta.sessions.create
const agent = {
  type: "agent_with_overrides",
  id: "agent_abc123",
  model: { id: "claude-opus-5-6", inference_geo: "global" },
};
```